Two collaborating labs sent Yuki their single-cell files, and the gene lists do not match. Before combining anything, she wants to know how many genes the datasets actually share. The sysVI batch-correction reference of the scvi-tools skill (bio-research plugin, anthropics/knowledge-work-plugins) handles different gene sets by intersecting the gene names, held in `var_names` on each AnnData object, and printing the count.

```python
common_genes = adata1.var_names.intersection(adata2.var_names)
print(f"Common genes: {len(common_genes)}")
```

The printed number tells Yuki how much common ground exists between `adata1` and `adata2`. If too few genes are common, the reference suggests two remedies: using gene mapping, or imputing the missing genes. Both suggestions are conditional on the overlap being too small, so the intersection check comes first. Its troubleshooting table links a small overlap to the datasets coming from different platforms.